`egress.cmaServer` in the `cma-sandboxes` Helm chart says where the Claude Managed Agents (CMA) server is, and it takes exactly one of three forms. `public: true` covers `api.anthropic.com` or a custom base URL on a public address. `pods` gives the `namespace` and `matchLabels` of a server running in the same cluster. `cidr` names a server on a private address outside the cluster, for example `10.20.0.5/32`. With `pods` or `cidr`, `port` is the server's port.

```yaml
egress:
  cmaServer:
    public: true
```